**Q: I've got a rough first draft of a team announcement and, honestly, a couple of questions I'd feel silly asking in front of everyone. Where in Claude Tag can I work on this without an audience?**

Open a direct message (DM) with Claude. A DM is the easiest place in Claude Tag to try things before anyone else sees them. You can shape the announcement there until it's ready, and you can ask whatever you would rather not post in a channel. Your DM isn't visible to any channel. The trade-off is that colleagues can't add what they know or correct Claude's answer while the work stays in the DM.